Routine support cases at the live event marketplace StubHub are taken all the way from inquiry to resolution by Claude, said StubHub's Timothy Addison in an Anthropic case study. He explained that the company's view of customer service had fundamentally changed and that it was becoming a core part of the product experience. Human agents remain part of the operation: the case study describes policy-compliant support at scale delivered by Claude working beside them.